**Someone sent me the "system card" for Claude Fable 5 and Claude Mythos 5. I've never read one. What's it about, and is it where I'd look up prices or model strings?**

The Claude Fable 5 and Claude Mythos 5 system card, at https://www.anthropic.com/claude-fable-5-mythos-5-system-card, has two subjects. One is the safety evaluations of the two models. The other is the set of decisions about their deployment. Open it when either of those is your question.

Prices and model strings have their own pages in the Claude Platform documentation. The full price list is on the Pricing page (https://platform.claude.com/docs/en/about-claude/pricing), and the workings of model IDs, aliases, and pinned snapshots are explained on "Model IDs and versioning" (https://platform.claude.com/docs/en/about-claude/models/model-ids-and-versions). Keep in mind that Claude Mythos 5 is available only to organizations verified through Anthropic's verification programs.